To get a file listing Claude Desktop's manageable settings without any values, you work from a window whose checkboxes all start out selected: deselect whatever isn't needed, run the export, and pick a save location. Reaching that window takes two menu steps, from the menu bar on macOS or the ☰ menu at the top-left of the sign-in screen on Windows and Linux. Choose **Help → Troubleshooting → Enable Developer Mode**, and after that **Developer → Export Configuration Template…**.